**`inferenceVertexOAuthClientId` and `inferenceVertexOAuthClientSecret`**

These two configuration keys turn on in-app Google sign-in when Claude Desktop on 3P uses Claude models on Google Cloud's Agent Platform (formerly Vertex AI). They hold the ID and the secret of the OAuth client, and they work only as a pair. When both are set, the app shows a **Sign in with Google Cloud** page at first launch. When only one is set, that page doesn't appear at all.